**`mcp-publisher login dns google-kms`**

`mcp-publisher login dns google-kms` authenticates to the official MCP Registry (in preview) by DNS TXT record, signing with a key held in Google KMS. `--domain` names the domain whose apex holds the record, and `--resource` gives the full path of the key version: project, `global` location, keyring, key name and version `1`. Use it to log in once the TXT record has propagated, which may take several minutes.

```bash
mcp-publisher login dns google-kms --domain="${MY_DOMAIN}" --resource="projects/${MY_PROJECT}/locations/global/keyRings/${MY_KEYRING}/cryptoKeys/${MY_KEY_NAME}/cryptoKeyVersions/1"
```